Run threads, the threads that carry out a dynamic workflow run in Claude Managed Agents (beta), have the plain `type` of `session_thread`. The server spawns them whenever the workflow needs one, and they aren't counted against the 25-child-thread limit. Clients get observation rights only: listing, reading and streaming work the same way as for other child threads, while sending input to a run thread or interrupting it by its ID is not possible. The route to stopping them is a request to the agent to stop the whole run.